Members' personal plugins can be deleted through the Plugins API, which is worth knowing before handing out a key meant only for uploads. The Enterprise Admin API key scope that uploads plugins and versions also deletes plugins, picks the version served to members, and changes installation settings; its name is `write:plugins`. A key that just downloads plugin files or reads plugins and their settings can do so with `read:plugins`.